Deploying Claude Enterprise is a technical milestone, but adoption depends on people knowing how to use Claude effectively. Structured training turns early curiosity into productive habits and lightens the support load on IT and on champions (enthusiastic early adopters). The program opens with a workshop lasting between 30 and 60 minutes on finding one's way around the interface, prompting effectively, and working with core features such as Projects and Artifacts. Held at launch and again for each cohort of new hires, these workshops are called All-Staff 101 Sessions.